A treasurer holds funds with Fireblocks and in a few self-managed blockchain wallets, and he wonders how Claude decides which platforms count as on-chain when he onboards wallets into Tres Finance.

The tres-wallets-upload skill in the TRES Finance plugin for Claude Code works by exclusion. Claude fetches the `ParentPlatform` enum, the live list of valid platform names, and removes any value matching a known exchange or custodian. The skill supplies a local heuristic list for this, which also holds banks, with entries such as BINANCE_EXCHANGE, COINBASE, KRAKEN, FIREBLOCKS, BITGO, ANCHORAGE and CHASE. Any platform not on that list is treated as an on-chain wallet requiring a standard blockchain address. FIREBLOCKS is therefore filtered out of the on-chain platforms. The list is only a heuristic: the authoritative live list of supported exchanges is fetched in Step EX-1 of the Exchange Flow.